**`ant auth login` with `--scope flagged_messages:read`**

`ant auth login` with these flags signs you in on Claude Platform to read a Safety Case's flagged messages (Safety Cases API, beta):

```bash
ant auth login --profile flagged-messages --scope flagged_messages:read
```

It sets `flagged-messages` as the active profile for every client on the computer. The token does nothing except read flagged messages, so any other request that uses it fails. When you finish, run `ant auth logout --profile flagged-messages` and switch back to your previous CLI profile. With no other profile, use `ant auth logout --all` instead.